**Q: Under our HIPAA configuration, Claude Desktop cleaned out a developer's old local Code tab sessions, but the SSH ones are still listed. Do those ever go away?**

They stay until the developer deletes them. When Claude Desktop deletes inactive local sessions, it leaves SSH sessions in the session list, complete with their titles, folder paths, and branch names. Deleting them by hand may not remove everything either: unsent messages and copies of the conversations can remain on the computer afterward. To find leftovers, check the Claude Desktop data folder (`~/Library/Application Support/Claude` on macOS, several folders on Windows) and the folders in `~/.claude/projects/` whose names begin with `ssh-`.